`path_prefixes` is an optional field of a Claude Tag Bundle credential, set in the Claude API's beta Create Bundle Credential request. It lists the starts of the paths that the credential, a secret for an outside service, is sent to. The field accepts up to 8 entries, each up to 128 bytes and each starting with `/`. Passing null or an empty list allows every path.

```json
"path_prefixes": ["/v1/orders", "/v1/invoices"]
```